**Is advisor output kept on Anthropic's servers after the response?**

*Curious what becomes of the second model's output when I use Claude's advisor tool.*

It isn't kept. The advisor tool (beta, header `advisor-tool-2026-03-01`) lets an executor model consult a higher-intelligence advisor model that Anthropic runs server-side. The advisor model's output is returned in the API response, and nothing is stored server-side after the response. The feature is eligible for zero data retention (ZDR). That eligibility carries one condition: restrictions apply to Covered Models, so check whether the models that you pair fall into that category before treating a request as ZDR eligible.